**Moving a Haiku 5.5 history between AWS accounts on Amazon Bedrock**

Replaying a Claude Haiku 5.5 conversation from a second, unlinked AWS account on Amazon Bedrock gets its thinking blocks dropped, unbilled and without failing the request, because on Bedrock the AWS account is what preserved thinking treats as your account. On Claude Models on Google Cloud (Google managed), the Google Cloud project plays that part. Your organization is the unit on Microsoft Foundry, Claude Models on Google Cloud (Anthropic managed), Claude Platform on AWS, and the Claude API.